**Q: I stream Claude's replies on Vertex AI in Python, but I also save each one to a database. I figured streaming meant I'd have to glue the chunks back together by hand. Is that so?**

No, the Python SDK assembles the message for you. After streaming completes, call `stream.get_final_message()` inside the `with` block, following the loop over `stream.text_stream`:

```python
with client.messages.stream(
    model=model,
    max_tokens=1000,
    messages=messages
) as stream:
    for text in stream.text_stream:
        pass  # Send to client in real application

    final_message = stream.get_final_message()
```

With `client`, `model` and `messages` as your SDK client, model name and conversation list, `final_message` holds the complete message object. You can use it for database storage, conversation history or further processing, while users still see the text arrive as it is generated.